Kwame is reading the published code of the agents-md mod, the built-in Claude Code plugin that loads `AGENTS.md` as project instructions. He notices calls that record usage and has two questions: what goes into those records, and whether the mod breaks in a setup that lacks the part that receives them.

The records hold counts and closed choices only, such as a number of files or one of the four mode names. They contain no path and no file text.

Every row goes through `$.telemetry.log`. `$.telemetry` is the noun of the telemetry plugin, another built-in mod, so the rows exist only where that plugin does. Where the telemetry plugin is not seated, the calls find no noun and are dropped without a trace, and nothing else changes: agents-md still handles instruction files in the same way.